**Code review: showing Claude the elapsed time in an agent loop**

*The change under review.* The pull request tells Claude that time matters and shows it a running clock. Before each Claude API request, it rewrites the `system` prompt with the current elapsed time. It also tightens the task budget, the token allowance that the model sees and paces itself against, as the clock advances.

**Comment 1: the idea fits this service.** Wall-clock time matters here, and in Anthropic's published runs, telling the model that time matters and displaying the elapsed time made tasks finish sooner and cost less. Those runs also showed a small score cost. Please attach eval results, because this is a tradeoff and needs validating on our workload.

**Comment 2: move the clock out of `system`.** The clock should never be delivered by rewriting `system`. Append it as a new message placed after the newest user message. Where our model accepts a mid-conversation system message, use that as the appended message. The request order then becomes the unchanged `system` prompt, the conversation so far, the newest user message and finally the clock message.

**Comment 3: stop adjusting the task budget.** Set the budget once, on the first request of the task. A change in the middle of a task invalidates the prompt cache, which works against the cost goal of this change.

**Comment 4: confirm support.** Task budgets are a beta feature with a streaming requirement, and some current Claude models do not offer them. Note in the description that the model we call supports them and that the request streams.